Mei leads listing quality at a secondhand furniture marketplace. Her house rules live in a written document, and her prototype simply asks a model whether each listing is acceptable. When a seller disputes a rejection, she cannot point to the exact rule that caused it.

"Content policy enforcement with Claude" (Claude Cookbook, August 2026) describes a different design with three parts. The written content policy is compiled into deterministic JSON rules. Typed fields are extracted from text and images, which covers both her listing descriptions and photos. A rule engine then produces auditable verdicts, and that engine never calls a model. Because the final decision comes from deterministic rules and not from a model's judgment, Mei can audit a verdict when a seller challenges it.